**Is a successful response enough proof?**

*For my EFS smoke test I was going to send a few calls and call it done if Claude replies. Is that a sufficient check, and can I run it while approval is pending?*

Look in your bucket as well. The check for a whole-application Enterprise Frontier Safeguards (EFS) setup on Claude Platform is to send test requests and confirm that new objects appear in the bucket.

Timing matters too: run the tests after Anthropic approves the user profile and before real traffic starts, so a pending approval is too early. Like any other request, each test carries the profile ID in the `anthropic-user-profile-id` header and goes through the workspace with EFS on.